Two minutes is the window in which a Zoom co-browsing session recovers automatically after a page refresh, with third-party cookies enabled for the reconnection. Opening new tabs does not end the session either, and changes in session state are reported through real-time events. The zoom-cobrowse-sdk reference skill in Anthropic's knowledge-work-plugins repository attributes all three behaviors to the Zoom Cobrowse SDK, under the names Auto-Reconnection, Multi-Tab Persistence and Session Events.